**In the terminal I type /model to pick a model. What do I do in Slack with Claude Tag?**

Claude Tag splits the job of Claude Code's `/model` command into two levels. An admin sets a default model for each Slack channel. As a user, you can switch models within a thread when a particular task calls for a different one. The model setting on your own machine has no effect, because a Claude Tag session runs in a sandbox that can't read your local Claude Code settings. If you think the whole channel should start on another model, ask an admin to change the channel default.